An application that streams its Claude API responses has to send its cache warm-up as a non-streaming call. The warm-up is the request with `max_tokens: 0` that writes the prompt cache before the first real request arrives. If shared request-building code turns streaming on for every call, the warm-up fails with an `invalid_request_error`. The setting responsible is `stream: true`, which the API refuses alongside a `max_tokens` of zero.